**Q: I saw something called Quo in the Claude marketplace. What is it?**

Quo is a business phone system that is listed as a plugin in the Claude marketplace. Its listing describes it as "a next-generation business phone system that helps teams engage customers, collaborate internally, and scale communication with AI — without losing the personal touch." That description names three purposes: talking with customers, working together inside the team, and handling more communication with the help of AI. Connecting the plugin gives Claude access to the customer conversations a team has in Quo, covering calls, text messages, and contacts.